Claude starts citing code from a repository that nobody on the platform team at a genealogy website remembers granting. Manual changes to its Slack settings were locked weeks ago, so the developer wonders how the access grew.

The lock, Claude Tag read-only mode, doesn't fully fix Claude's access. Access comes from Claude Tag Bundles, which give Claude things such as repositories. The mode makes claude.ai and Slack refuse a person attaching or detaching a Bundle, but it allows some Bundle changes, including editing what a Bundle holds. Someone can therefore widen Claude's access while the mode is on.

To catch some of these changes, the team's pipeline (its scripts or Terraform configuration calling the Claude Tag API) should compare each Bundle's repositories, plugins, credentials, and domains with what it set. That API is in beta, for Claude Enterprise organizations only.